# Design note: one sandbox per session, with an SDK worker inside

**Context.** Our Claude Managed Agents (beta) `self_hosted` environment gives each session its own sandbox. On the host, `ant beta:worker poll --on-work` claims work items (queue entries that represent sessions) and calls a script that launches the sandbox. Inside runs the Python SDK's `EnvironmentWorker`.

**Entry method.** We use `handle_item()` (TypeScript: `handleItem()`; Go: `HandleItem()`). It processes one item that a poller already claimed and returns once the worker finishes with that item's session. Our own polling code could replace the CLI poller later. We rejected `run()` (Go: `Run()`), which never stops on its own and keeps taking new sessions.

**Identifiers.** The method accepts `work_id`, `session_id`, `environment_id` and `work_secret`. TypeScript spells them `workId`, `sessionId`, `environmentId` and `workSecret`, and Go uses `WorkID`, `SessionID`, `EnvironmentID` and `WorkSecret`. Each omitted value falls back to the matching variable, such as `ANTHROPIC_WORK_ID` or `ANTHROPIC_SESSION_ID`, so we pass them through the sandbox's environment. The poller does not set `ANTHROPIC_WORK_SECRET`, so we supply that one ourselves.

**Working directory.** We set `workdir` (Go: `Workdir`; `ant` CLI: `--workdir`) to `/workspace` explicitly. Left unset, it would be the current directory. `/workspace` is merely the path in the self-hosted samples and the place where Anthropic's cloud sandboxes store skills and repositories.

**Deliverables.** The agent's system prompt gives `/workspace/outputs` as the full path for final files. It lies inside the working directory, so the worker's file tools can write to it. A location elsewhere would have to be added to `allowed_roots` (TypeScript: `allowedRoots`; Go: `AllowedRoots`). Only SDK workers have that option, so the inside path also remains valid if we switch to the CLI worker.